Claude Fable 5.2, Mythos 5.2, Opus 5.6, and Sonnet 5.6 mark a gap between the two Bedrock options: SDK retries of refused Messages API requests are listed for them on Amazon Bedrock (bedrock-runtime) but not on Amazon Bedrock. What Amazon Bedrock does cover is Haiku 5.5, Sonnet 5.5, Opus 5 and 5.5, Fable 5 and 5.1, and Mythos 5 and 5.1. The feature being compared is client-side fallback, in beta on both.